Code review and task delegation are the two jobs handled by slash commands in one Snowflake-focused plugin for Claude Code. Alongside those commands it supplies skills, which its listing names as routing, run, and setup. This plugin, which automatically passes Snowflake prompts on to Cortex Code for execution, is listed in the claude.com plugin marketplace as Snowflake Cortex Code.